# Design note: three ways to build an inventory of Claude usage

**Question.** A security team wants a list of what is running in its Claude environment and how the pieces relate. WithWings, Wiz and Zenity all perform discovery through integrations with the Claude Compliance API, which is offered to Claude Enterprise plans and Claude Platform customers. They differ in what they find and what they map.

| Integration | Discovers | Maps or tracks |
|---|---|---|
| WithWings | AI agents and sessions across a Claude Enterprise environment | Their identities, permissions and integrations |
| Wiz | AI projects, models and users | Identity relationships, and model usage across the enterprise |
| Zenity | All Claude agents, MCP servers, connected resources and non-human identities | Their relationships and security posture |

**Notes on each option.**

The Wiz connector pairs its discovery with risk findings. Elevated roles and sensitive data held within knowledge bases are two examples of the security risks that it identifies. Of the three, Wiz is the one described as tracking model usage.

Zenity builds its inventory automatically, and its mapping begins at the moment a session starts. Its inventory explicitly includes servers that use the MCP open standard, as well as non-human identities, which are identities held by software instead of by people.

For WithWings, the objects of interest are agents and sessions, and its stated scope is Claude Enterprise.

**Recommendation.** Start with Wiz if the inventory has to cover projects, models and users. Look at Zenity if it has to include MCP servers and connected resources, and at WithWings if the team mainly needs each agent's identity, permissions and integrations.